**`-32001` `Invalid access token` (Zoom MCP Server)**

`Invalid access token` is a message that the Zoom MCP Server returns under code `-32001`, according to the MCP error reference in the partner-built Zoom plugin. The reference gives four possible causes: the token has expired, it was revoked, it is malformed, or it is missing required scopes (the permissions attached to the token). Its fix is to refresh the token and verify the MCP-specific scopes.